**I'm building a pull request agent on Claude Managed Agents and was about to define `create_pr`, `review_pr` and `merge_pr` separately. One tool per operation is cleanest, right?**

The recommended design goes the other way. For custom tools in Managed Agents (beta), which you define and run in your own code, group related operations into fewer tools. Your three would become a single tool with an `action` parameter that selects the operation. A smaller set of more capable tools leaves less ambiguity about which one to pick, and it makes the overall tool surface easier for the agent to navigate. Explain in the tool's description what each `action` value means and how it affects behavior.